# Two services, one target: a conversation about consolidating on Claude Opus 5.6

Priya maintains a contract summarizer on Claude Opus 4.7 and a project planner on Claude Opus 4.5. Both use the Messages API. She asked her colleague Tomas what to clean up before moving them to Claude Opus 5.6.

**Priya:** The summarizer sends a beta header for the large context window. Does that stay?

**Tomas:** Take it out. Claude Opus 5.6 gives you the whole 1M token context window without a beta header. The same advice holds for code coming from Claude Opus 4.6.

**Priya:** The planner sends three: `interleaved-thinking-2025-05-14`, `effort-2025-11-24`, and `fine-grained-tool-streaming-2025-05-14`.

**Tomas:** Delete the first two. Had the planner been on Claude Opus 4.1, the interleaved thinking header would still go, along with `token-efficient-tools-2025-02-19` and `output-128k-2025-02-19`.

**Priya:** And the third?

**Tomas:** That one is replaced, whether you start from Claude Opus 4.5 or 4.1. Put `eager_input_streaming: true` on each user-defined tool that needs fine-grained streaming.

**Priya:** That leaves the planner with no beta features at all.

**Tomas:** Then send its requests with the SDK's standard Messages method.

**Priya:** Will the planner's output look different?

**Tomas:** Review the prompt. The time estimates of Claude Opus 5.6 usually assume that the model itself does the work. Your planner schedules human contractors, so the prompt should say that people will do it. Compared with Claude Opus 5.5, Claude Opus 5.6 also writes more concisely, can read more on research tasks, and can start calling tools before it has stated a plan.